**Q: `NewBetaTextBlock` always worked as an argument to `NewBetaSystemMessage`. Why does the Go compiler reject it in Claude SDK v2?**

System messages have their own block types in v2 (API version `2026-10-21`). `NewBetaSystemMessage` now takes `BetaSystemMessageParamContentUnion` blocks, the element type of `BetaSystemMessageParam.Content`. That union holds `text`, `tool_addition`, and `tool_removal` blocks. Rewrite the text block like this:

```go
// v1
anthropic.NewBetaTextBlock("Be brief.")

// v2
anthropic.BetaSystemMessageParamContentUnion{OfText: &anthropic.BetaTextBlockParam{Text: "Be brief."}}
```

Outside beta the type is narrower. `SystemMessageParam.Content` is a `[]TextBlockParam`, so a non-beta system message contains text blocks only, with no tool addition or tool removal blocks.